**Design review tomorrow. One of our Java services dispatches Claude's tool calls itself, another uses the SDK's tool runner, and both stream. Where should input validation live in each?**

In the Anthropic Java SDK, the answer depends on who runs the tool.

For the service that dispatches calls itself, validate before the call. Check `stopReason()` and the tool input first, because input that was cut off or isn't valid JSON comes back as `{}`.

For the service on `toolRunner.streaming()`, validate inside the tool. The runner does the invoking, and although it skips a call that `max_tokens` cut off, it executes a call that has invalid JSON. The tool's own code has to catch that input.